A small software team that builds back-office tools on .NET keeps getting the same kind of request: produce documents from code, with no one opening a desktop program to click through menus. One developer on the team uses Claude for coding help and wonders whether anything in Claude's catalog is aimed at exactly this work.

The DevExpress Office & PDF File API is a plugin listed in the Claude marketplace. Its listing describes it as a set of DevExpress Office File API skills for headless .NET document automation. A skill here is a packaged unit of guidance for one DevExpress library, with a note on when to use it. The developer can add the plugin from its marketplace page with the "Add to Claude" button, which opens in a new tab.